To let an agent publish episodes of a webcomic, a developer writes the hosting provider's key into a file in the agent's workspace, where the provider's SDK can read it. Anything running in that workspace can now read it too.

Claude Managed Agents vaults handle this case. A vault stores credentials, and besides MCP auth it holds `environment_variable` credentials for non-MCP services: CLIs, SDKs and direct API calls. Create one with the SDK method `client.beta.vaults.credentials.create`, then attach the vault to the session through `vault_ids`.

The sandbox (the session's container, where tools execute) sees only a placeholder. The real value is substituted at egress, as the request leaves for the hosting provider. One exception applies: if a service sends the secret back, for example by echoing it in a response, the sandbox does see it.